Kepler's architecture, built for financial research, applies wherever professionals need verifiable answers from large document collections, according to Anthropic's April 30, 2026 article on the company. The article offers two examples outside finance: healthcare providers reconciling clinical trial data against treatment protocols, and legal teams tracing precedent across decades of case law. In each case it describes the same pattern: "Claude reasons about the question and infrastructure guarantees the answer." Kepler's finance pipeline used Claude Opus 4.7 and Claude Sonnet 4.6.